Giving AI tools and agents access to developer knowledge from Stack Overflow is the stated purpose of one entry among the Claude marketplace's plugins. That entry describes itself in a single sentence: "Enables AI tools and agents to access trusted developer knowledge from Stack Overflow." A developer looking for this capability in the marketplace will find it under the plugin name Stack Overflow.